**Troubleshooting: a tool search setup on Claude Platform is not working**

The tool search tool lets Claude discover deferred tools, meaning tools that are loaded only after a search finds them. If a setup does not behave as planned, check these items in order.

**Model.** The Regex and BM25 variants both require Claude 4.5 or a later model.

**Platform and API.** Tool search has stable status on the Claude API, Microsoft Foundry, Claude Platform on AWS, Amazon Bedrock, and Claude Models on Google Cloud (Anthropic managed and Google managed). Code on Amazon Bedrock's bedrock-runtime must call the InvokeModel API, since the Converse API lacks the feature.

**Request shape.** In the Python SDK, the search entry needs only `type` and `name`. A deferred tool is a normal definition with `"defer_loading": True` added.

```python
client = anthropic.Anthropic()

response = client.messages.create(
    model="claude-opus-5-6",
    max_tokens=2048,
    messages=[{"role": "user", "content": "Find my notes about the budget."}],
    tools=[
        {"type": "tool_search_tool_regex_20251119", "name": "tool_search_tool_regex"},
        {
            "name": "search_files",
            "description": "Search through files in the workspace",
            "input_schema": {
                "type": "object",
                "properties": {"query": {"type": "string"}},
                "required": ["query"],
            },
            "defer_loading": True,
        },
    ],
)
```

Confirm that the search entry does not carry the flag. At least one tool must stay non-deferred.

**Uncertainty about stored definitions.** The tool is eligible for zero data retention (ZDR), with restrictions for Covered Models. Anthropic searches the request's tool definitions in memory on each call and stores nothing after the response.